**`data-app-status` on the MCP Inspector's Apps screen**

`data-app-status` is an attribute on the element matched by `[data-testid="apps-form"]` in the web MCP Inspector. It belongs to the stable automation contract of the Apps screen, where MCP Apps (tools with a UI widget) are rendered. The value moves from `idle` to `loading` and ends at `ready` or `error`. On `error`, the `data-app-error` attribute carries the reason. Automation should poll it instead of sleeping.

```
[data-testid="apps-form"]
```